**Q: I'm fairly new to Go modules. How do I add Anthropic's Claude library to my project at one specific version rather than whatever happens to be newest?**

Run `go get` with the version attached after an `@` sign. For the Anthropic SDK for Go, the library that gives Go applications access to the Claude API, the command is:

```sh
go get -u 'github.com/anthropics/anthropic-sdk-go/v2@v2.27.0'
```

This adds the SDK to your project as an explicit dependency and installs version v2.27.0. The part before the `@` is the module path, which includes the `/v2` suffix, and the part after it is the version you are pinning. Check that you have Go 1.25 or later, since the SDK requires it.